The `compaction` block plus the last three messages can replace your message list after threshold compaction (beta, `compact_20260112` edit) in the Claude API, but async tools call for two checks at each compaction. First, was a call still running at the block, meaning its latest earlier `tool_result` has `status: "running"`? Second, does one of those three messages have a `tool_result` for a call from before them? If either is true, keep your list, append the response, and continue the request. Detect compaction by finding the block rather than by `stop_reason`.